Vault secret substitution in Claude Managed Agents is outbound only: the real secret of an `environment_variable` credential replaces the sandbox's placeholder on outgoing requests, and responses are not redacted. A client that exchanges the secret for a session token, such as an OAuth client-credentials grant, receives that token in the sandbox unredacted. The safe pattern is to perform the exchange yourself and store the resulting token in the vault instead.